Might any proxy, on the first host or an added one, still be presenting the old server certificate? Ask this while checking a Claude Enterprise MCP tunnel if a certificate authority (CA) was lost, or if replacing it failed or is still in progress. A yes means the old CA belongs among the expected CAs, so copy its fingerprint from your records onto the list. This is one case of the step "Add any other CA that a proxy might still serve."